A new hire on a travel-itinerary team has just received API access. She wants to watch a Claude response arrive piece by piece before she opens the codebase, and she would rather not create a throwaway project for it.

The `ant` CLI handles this from the terminal. Its `ant messages create` command sends a Claude Messages API request, and the `--stream` flag makes it stream the response:

```bash
ant messages create --stream \
  --model claude-opus-5-6 \
  --max-tokens 1024 \
  --message '{role: user, content: "Hello"}'
```

The remaining options are the same ones a non-streaming call takes. `--model` picks the model, here Claude Opus 5.6, `--max-tokens` caps the output length, and `--message` supplies the user turn. To try an itinerary prompt, she replaces "Hello" inside `content` and leaves `--stream` in place.